# Comparing the Claude Tag error details that carry extra fields

Many error details objects in the beta Claude Tag organization API contain only an `error_code`. Several add a field that points at what went wrong, and those fields take three shapes: an array, a map or a single identifier.

| Error code | Extra field | Type |
|---|---|---|
| `plugin_not_available` | `plugin_ids` | array of string |
| `repository_not_available` | `repositories` | array of string |
| `repository_read_only` | `repositories` | array of string |
| `repository_writable` | `repositories` | array of string |
| `repository_renamed` | `current_names` | map[string] |
| `slack_channel_set_up_environment_not_found` | `slack_channel_id` | string |
| `slack_channel_set_up_settings_conflict` | `slack_channel_id` | string |
| `slack_channel_set_up_settings_refused` | `slack_channel_id` | string |

**Arrays.** All four arrays keep the order in which the request sent its values. In `BetaPluginNotAvailableErrorDetails`, returned with HTTP 400 when an update adds a Plugin the organization cannot use, `plugin_ids` holds every requested identifier that names no available Plugin. `BetaRepositoryNotAvailableErrorDetails`, also HTTP 400, covers an added entry that names nothing available to the organization. It shares the field name `repositories` with `BetaRepositoryReadOnlyErrorDetails` and `BetaRepositoryWritableErrorDetails`, and in all three each affected entry comes back as sent.

**The map.** `BetaRepositoryRenamedErrorDetails` differs because it supplies a second value. Its `current_names` field pairs each affected entry, as sent, with the repository's current entry.

**The single identifier.** The three Slack channel set-up objects do not echo list entries. Each gives `slack_channel_id`, which begins with `slch_` and identifies the channel that the request set up.